**Q: Where do I look up the exact rules for what happens when Claude declines a request?**

Use the Claude Platform "Refusals and fallback reference". It is the lookup material for the fields, rules, and limits of three connected topics. The first is refusals themselves. The second is fallback, in which another model takes over a refused request. The third is fallback credit, which involves a credit token on a refusal and a retry that has to match certain things.

If you don't yet know what refusals and fallback are, begin with the "Refusals and fallback" guide, which explains the concepts and how to handle them. Turn to the reference afterward, when you need a specific field, rule, or limit.